A research agent that Devon wrote for a market analysis team calls tools for a long time, and its conversation keeps growing. He wants the history condensed at a point he chooses, such as the end of a research phase, and he doesn't want to interrupt the turn in progress.

Devon's agent runs on `BetaToolRunner`, the tool runner in the Anthropic TypeScript SDK that `anthropic.beta.messages.toolRunner()` creates. Its `compactBeforeNextTurn()` method schedules a compaction of the conversation for when the current turn has finished:

```ts
runner.compactBeforeNextTurn();
```

Called with no argument, the method defaults to `{ type: 'summarize' }`. To configure it, Devon passes the same config that the `compaction` param of `messages.create()` takes. The runner's own creation parameters cover all standard message parameters except `compaction`, so he doesn't set that param when creating the runner.